Someone mentions `@Claude` in a Slack channel that has a guest and receives, in place of an answer, a brief note from Claude Tag that it doesn't respond where guests are included, plus a link to the relevant setting. A mention in a Slack Connect channel shared with another company would bring no note at all. Both outcomes come from **How should Claude work in channels with guests** being at its default value, **Restrict**.